Amara's release-notes skill now kicks in whenever she asks for a changelog and stays quiet when she asks for something else. She is tempted to call it finished, although she has only been watching whether the skill loads and has barely read what it writes.

Reliable triggering settles one question about an Agent Skill: whether the agent loads `SKILL.md` for the right tasks, which depends on the `description` field. A trigger test passes or fails on whether the skill was invoked, so it says nothing about the results. Once a skill triggers reliably, the next step is to evaluate whether it produces good outputs. For Amara that means setting up test cases for the skill, grading the results that the agent produces with it, and iterating on what the grades reveal.